**Q: Two things for my Claude Code plugin evals: can a case start mid-conversation, and can Claude read some reference files I keep with the case?**

Yes to both, through fields that exist only in `case.yaml` and not in `prompt.md` frontmatter.

`context.history_file` points to a `.jsonl` transcript in the case directory. `claude plugin eval` resumes that transcript, and the case's prompt arrives as the next user turn.

`context.add_dirs` lists directories inside the case directory that Claude may read during the run. The grant is read-only. Plugin evals require Claude Code v2.1.269 or later.

```yaml
schema_version: "1.1"
name: follow-up-question
context:
  history_file: earlier-session.jsonl
  add_dirs: [reference]
```